How does Go code tell a text block from a tool call in a Claude API response? The Anthropic Go SDK delivers both as a `ContentBlockUnion`, so the code needs the concrete variant, which a type switch on `block.AsAny().(type)` supplies. Once a tool call is identified, its arguments still have to be decoded into your own struct with `json.Unmarshal`. The raw JSON string to decode comes from `variant.JSON.Input.Raw()`.

```go
for _, block := range resp.Content {
    switch variant := block.AsAny().(type) {
    case anthropic.TextBlock:
        fmt.Println(variant.Text)
    case anthropic.ToolUseBlock:
        fmt.Println(variant.JSON.Input.Raw())
    }
}
```